On Monday morning, a site reliability engineer at a fitness-class company sees reports that participants cannot get into their live sessions, which run on the Zoom Video SDK. She needs a first thing to check. The forum-questions reference in the Zoom plugin, published in Anthropic's knowledge-work-plugins repository, names two items to confirm when joins fail: signature expiry and clock skew. Expiry is whether the signature has passed the time until which it is valid, and clock skew is a difference between the clocks of the machines involved. The advice sits under the heading "Signatures (Common Failure Point)", next to the rule that signatures must be generated server-side. She therefore looks at when the failing signatures expire and at whether the clocks agree.